Omar linked a ride app to Claude last month but never used it. When he asks Claude for a ride to the airport, it shows several options and waits, which puzzles him, since Claude used his other linked services without stopping.

This is expected behavior for some connectors, the MCP servers that link Claude to apps. For types such as music, restaurant booking, and rides, Claude can ask the user to choose first. It displays the connectors that fit the request and waits for a pick, even when one of them is already connected. Claude can skip the question if Omar names the connector, has used it for that kind of request before, or has told Claude to use it. Naming the ride app in his message is the quickest route. Claude can use other connected connectors without asking him to choose.